Priya is renaming a component across forty files in a React project on her laptop, and Claude Code stops to ask before each change. She has been pressing approve so often that she no longer reads the prompts.

What she needs is a different permission mode, the Claude Code setting that decides which actions Claude takes without asking first. In `acceptEdits` mode, Claude creates and edits files in her working directory without prompting. This describes sessions running on her own computer; cloud sessions handle the mode in their own way.

She can confirm the mode is active by checking the status bar, which reads `⏵⏵ accept edits on`. Some actions can still prompt in this mode, such as a path outside her working directory and `additionalDirectories`, or a write to a protected path.